Training slides for a telecom's field-technician assistant are nearly done, assembled from Anthropic's general pages on how stored prompts and responses are managed. A reviewer notices that the instructions describe the Claude Console, while the assistant reaches Claude through Google Cloud's Agent Platform.

The subject is Enterprise Frontier Safeguards (EFS), a beta feature that on Agent Platform holds encrypted copies of covered prompts and responses in Cloud Storage buckets in the customer's project. Apart from the material specific to this platform, the EFS pages are written for the Claude Console. An Agent Platform customer should therefore ask its Anthropic account team about four topics: storage, keys, Transcripts and Safety Cases.

The slide author marks those four parts as unconfirmed and sends the questions to the account team, which also supplies EFS access and the setup guide. A company with no account team starts with the Anthropic sales team.